**The SumUp Plugin for Claude**

The SumUp plugin is listed in the Claude plugin marketplace on claude.com. It supplies skills for SumUp payment integrations and offers guided implementation to developers who want to add SumUp payment processing to their apps. Its scope spans two kinds of checkout flow: terminal flows and online flows.

Because a SumUp integration can take several shapes, the plugin includes a decision framework for choosing the right integration path. The framework serves three situations. A developer may be building an in-person point-of-sale (POS) app that works with card readers. Another may be embedding an online checkout widget. A third may be orchestrating payments on the server side through an API.

Two resources support the work. The first is a connection to SumUp's MCP (Model Context Protocol) server, which gives the plugin live API access. The second is bundled reference documentation that describes 18 integration types in detail.

Part of that documentation concerns server SDKs, the software development kits used in backend code. Seven are covered:

- Node.js
- Python
- Go
- Java
- PHP
- Rust
- .NET

A team with a Go backend and a team with a PHP backend can therefore both find reference material for their SumUp server SDK in the same plugin. The rest of the reference documentation deals with SumUp's terminal solutions and its online payment options.